The HubSpot Properties API describes and creates the properties that CRM records carry. `GET /crm/v3/properties/{type}` returns all properties for an object type. Adding a property name to the path returns that one property's full definition, including its `options[]`. A `POST` to the object type's path creates a custom property, and `options` is the only optional key in its body. The HubSpot plugin in `anthropics/claude-tag-plugins` documents these calls in its API reference.

```
GET  /crm/v3/properties/{type}
GET  /crm/v3/properties/{type}/{name}
POST /crm/v3/properties/{type}
Body: {name, label, type, fieldType, groupName, options?}
```